Structured outputs are not confined to the Claude API. The feature, which has Claude answer in JSON that follows a schema from the request, is stable there and also stable on each of these platforms:

- Amazon Bedrock
- Amazon Bedrock (bedrock-runtime)
- Claude Platform on AWS
- Claude Models on Google Cloud (Anthropic managed)
- Claude Models on Google Cloud (Google managed)
- Microsoft Foundry

Counting the Claude API, that makes seven platforms, and all seven have the same stable status.